**Is there a single "failed" status for marketplace syncs, or several I have to match?**

There are four failure values. On a marketplace object in the Claude Enterprise Plugins API, `sync_status` reports the outcome of the most recent synchronization and takes one of six values: `success`, `in_progress`, `failed_content`, `failed_transient`, `failed_auth` or `failed_limits`. A check against a plain `failed` string would match none of them.

Allow for `null` as well. The field is `null` until a synchronization is first attempted. A marketplace whose `source` is `manual` never has a synchronization attempted, so its `sync_status` stays `null`. The field describes only the latest attempt, not earlier ones.